The "Community general session" was a session on the program of Code w/ Claude 2026 San Francisco, Anthropic's developer conference. It was scheduled for May 7, 2026, in San Francisco, USA, and was given a 15-minute slot running from 09:30AM to 09:45AM. The speaker listed for the session was Boris Cherny of Anthropic.